Two switches, skills and code execution, should both be on in a Team or Enterprise organization in Claude.ai before the upload takes place. To reach them, the Organization Owner goes to Organization settings, enters "Skills" in the search, and clicks the result listed first. Confirming both switches is the step that precedes uploading the Scientific Problem Selection skill for the organization.